Halfway through a tutorial run, a junior developer named Tomás sees "Skill directory not found" at the financial modeling step. He also wants to read the valuation code before trusting its numbers, but he cannot tell where it is kept.

He is running the Claude Cookbook notebook "Building custom Skills for Claude" (October 15, 2025). Its Financial Modeling Suite, an example custom skill made of several files, belongs in `custom_skills/creating-financial-models`, and the Python upload cell prints that warning when the folder is missing:

```python
from pathlib import Path

SKILLS_DIR = Path.cwd().parent / "custom_skills"
modeling_skill_path = SKILLS_DIR / "creating-financial-models"
print(modeling_skill_path.exists())
```

Once the folder is in place, Tomás has two files to read. `dcf_model.py` is the discounted cash flow (DCF) valuation model, and `sensitivity_analysis.py` is the sensitivity analysis framework.